After buying a competitor, a pest-control company has two accounts with the same scheduling vendor. Its developer expects to need a second organization identifier so the vendor can tell which account the route agent means.

With workload authorization grants in Claude Managed Agents (beta, by request), an agent calls an MCP server under its own identity, and each signed grant carries an issuer URL identifying your organization. That issuer is the same for all of your accounts, while one authorization server often serves many accounts. The issuer alone therefore can't separate them.

The `aud_tenant` field on the `wag` credential does. The name is short for "audience tenant": the audience is the authorization server that receives the grant, and the tenant is your account there. Set it to the account's identifier, and the server can issue the token for the correct account. Java and PHP spell it `audTenant`; C# and Go use `AudTenant`.